Months after classifying a hiring tool, a legal ops manager is asked why it was rated high risk. He wants every rating in the register to carry its reason so nobody has to reconstruct it.

The ai-governance-legal `/ai-inventory` skill (anthropics/claude-for-legal) builds this in. After a tier is chosen, it tells Claude to write the tier and a one-sentence `tier_basis` that cites the EU AI Act article or Annex entry that matched, tagged `[verify against current AI Act text]`. The skill's sample record for a resume screening tool shows the result:

```yaml
    tier: high_risk
    tier_basis: "Annex III(4)(a) — employment, recruitment selection [verify against current AI Act text]"
```

The tag is there because the article mapping is complex and the Act is still phasing in, and the lawyer owns verification.